### Forgot what I named them

*"Over time I've done several `ant auth login --profile something` runs for the Claude API and lost track of the names. Can the CLI tell me?"*

It can, and the command needs no arguments:

```bash
ant profile list
```

This shows the profiles of the `ant` CLI. A profile is the name a sign-in is stored under, and signing in with a `--profile` name that doesn't exist yet creates it, which is how your collection grew. Once you spot the name you were after, inspect it with `ant profile get --profile other-ws` (substituting your own name), or make it the active profile with `ant profile activate`, as in `ant profile activate default`.